**Q: I connected our GitHub Enterprise Server to Claude Code and expected to see contribution metrics, but there aren't any for those repos. Did I miss a permission?**

You didn't miss anything. Claude Code contribution metrics are not supported for GitHub Enterprise Server (GHES), because they require repositories hosted on github.com. The limitation comes from where the repository lives, not from how you configured the GitHub App. You still have some visibility, though: the Claude Code analytics dashboard continues to show usage metrics for work done in GHES repositories. On the Team and Enterprise plans that support GHES, expect usage metrics for your self-hosted repositories and contribution metrics only for repositories on github.com.